**MCP Tasks extension: how does a server declare it?**

Add its identifier to the `extensions` field of `ServerCapabilities`, the object in which a Model Context Protocol (MCP) server describes what it supports. In the 2026-07-28 schema, the declaration is:

```json
{
  "extensions": {
    "io.modelcontextprotocol/tasks": {}
  }
}
```

The key `io.modelcontextprotocol/tasks` is the extension identifier. Write it in full, because extension keys MUST follow the `_meta` key naming rules and carry a prefix. The value is the settings object for the extension, and the empty object here means that the server supports Tasks with no settings.